Just after Claude in Chrome finishes a usage summary from Amplitude and Mixpanel, chief of staff Anders gets a message from his finance director: the update should include revenue as well. Those figures sit in Stripe, and Anders expects to redo the whole request.

Starting over is unnecessary. Claude in Chrome can look in a new tab and add another data source to an existing metrics summary. Because the extension works through the user's browser sessions, Anders logs into Stripe in Chrome and sends a follow-up in the same conversation:

```
Can you also pull our revenue metrics from Stripe? I need MRR, new
subscriptions this week, and churn rate. Add them to the summary.
```

MRR is monthly recurring revenue. Claude pulls the three figures and adds them to the summary it already compiled.